# `Claude Code does not use ALL_PROXY to load your organization's settings`

This message states a limit on how Claude Code fetches an organization's settings: the `ALL_PROXY` variable plays no part in loading them. It belongs to the fetch and caching behavior of those settings. Having `ALL_PROXY` set therefore doesn't mean Claude Code will use it for this particular load. The message applies to the CLI, the Desktop app and cloud sessions.